**Worked example: a prior authorization review and an appeal review with Claude**

Anthropic's healthcare solutions page says prior authorization reviews, in which a procedure is checked for coverage in advance, take hours of cross-referencing while patients wait. It says Claude flags documentation gaps, catches who's been overlooked, and drafts requests ready for review. Two sample outputs on the page, both built on illustrative data, show the format.

**Sample 1: robotic-assisted peripheral lung biopsy**

1. *Validation.* The provider's NPI (identifier number) is verified, procedure code CPT 32405 is verified billable, diagnosis code ICD-10 R91.1 is verified, and coverage policy LCD L38319 applies.
2. *Medical necessity.* Four criteria are marked met: a pulmonary nodule on imaging (2.3cm spiculated nodule), tissue diagnosis warranted, surgical candidate, and less invasive approach tried (a prior bronchoscopy was non-diagnostic).
3. *Recommendation.* Approve.
4. *Audit trail.* The checks cite the NPI Registry MCP, ICD-10 Database MCP and CMS Coverage Database MCP (data sources connected through the Model Context Protocol), plus uploaded files for the documentation review.

**Sample 2: lumbar spinal fusion L4-L5 appeal**

For denied claims, Anthropic says Claude helps providers build stronger appeals and helps payers process them faster. In the sample, the claim was denied under codes MN-401 and MN-403, and the review identifies the gap: the procedure note for the third epidural steroid injection was missing from the original submission. Each policy criterion is set beside evidence, such as 18 physical therapy sessions against a minimum of 12. With the note now included and all six criteria met, the recommendation is to approve the appeal. The footer reads: "Generated by Claude | Requires reviewer sign-off before member notification".